**What does `OfTool` do in this snippet?**

*Reading a coworker's Claude integration in Go, I see `{OfTool: &addTool}` inside a slice. Is that boilerplate I can strip out?*

Leave it in. The `Tools:` field of an Anthropic Go SDK request holds `ToolUnionParam` values, and `OfTool` is the union field for a tool that the developer defines as a `ToolParam`. For a tool variable `t`, the wrapped form is `anthropic.ToolUnionParam{OfTool: &t}`, with a pointer to the tool.

```go
addTool := anthropic.ToolParam{
    Name:        "add",
    Description: anthropic.String("Add two integers"),
    InputSchema: anthropic.ToolInputSchemaParam{
        Properties: map[string]any{
            "a": map[string]any{"type": "integer"},
            "b": map[string]any{"type": "integer"},
        },
    },
}
tools := []anthropic.ToolUnionParam{{OfTool: &addTool}}
```

Anthropic-defined tools use the same union through their own fields, such as `OfBashTool20250124`.